Step 3 of the clinical-trial-protocol skill, titled "Clinical Protocol Intervention Details", is a subskill in Anthropic's anthropics/healthcare GitHub repository. It generates Sections 6-7 of a clinical study protocol, the parts specific to the device or drug under study. These sections add intervention administration, dose modifications where they apply, preparation and handling, randomization and blinding, compliance monitoring, and discontinuation procedures to the protocol foundation written in Step 2. Like everything the skill generates, the result is a preliminary protocol, not an official FDA or IRB determination or approval.